**Q: So I've got cloud recording starting in my Zoom Video SDK Windows app, which is great, but how does my code find out when the recording pauses, stops or otherwise changes?**

The Zoom Video SDK for Windows reports cloud recording status changes through a callback on your `IZoomVideoSDKDelegate` subclass named `onCloudRecordingStatus`. It receives two arguments: a `RecordingStatus` value describing the state, and an `IZoomVideoSDKRecordingConsentHandler*` used for accepting or declining recording consent. The cloud recording example in the partner-built Zoom plugin (anthropics/knowledge-work-plugins) does no work inside the callback itself. It forwards both arguments to `RecordingManager::OnRecordingStatus`, a method on the example's own wrapper class:

```cpp
void onCloudRecordingStatus(RecordingStatus status,
                            IZoomVideoSDKRecordingConsentHandler* handler) override {
    m_recordingManager->OnRecordingStatus(status, handler);
}
```